A freelance developer packaging his first Claude Code plugin has created the hidden folder for the plugin's settings file and wonders whether everything else belongs inside it too. The standard plugin example in the plugin-structure skill, part of the plugin-dev plugin in anthropics/claude-plugins-official, answers by layout. In its sample `code-quality` plugin, the `.claude-plugin/` directory contains one file, the manifest `plugin.json`, which holds the plugin's name, version and other details. The five component directories sit beside `.claude-plugin/` at the plugin root rather than within it. To match the example, he arranges his paths like this:

```
code-quality/.claude-plugin/plugin.json
code-quality/commands/
code-quality/agents/
code-quality/skills/
code-quality/hooks/
code-quality/scripts/
```

His lint command therefore goes at `commands/lint.md` under the plugin root, outside `.claude-plugin/`.